**Q: I call the beta plugins API through Anthropic's SDK libraries, and I can't find the Beta-prefixed error types for things like `plugin_name_taken` anymore. Where did they go?**

They were renamed and moved. The release notes for version 2.20.0 of Anthropic's `ant` CLI (2026-12-14), which added plugins and plugin marketplaces outside beta, reported the change for beta callers of the SDK libraries. The error and details types for these six errors lost their Beta prefix and moved out of the beta namespace:

- `plugin_name_taken`
- `registration_pending`
- `scan_failed`
- `scan_pending`
- `skill_name_taken`
- `unsupported_charset`

Plugin types that had been nested under each use also became shared named types, so update references to those nested types too.